Which customer, and which app? An unlink through the Claude API answers the first question in the URL and the second in the request body:

```bash
curl https://api.anthropic.com/v1/user_profiles/uprof_01HV9Z/unlink \
  -H "authorization: Bearer $ANTHROPIC_AUTH_TOKEN" \
  -H "anthropic-version: 2026-10-21" \
  -H "anthropic-beta: user-profiles-search-2026-08-30" \
  -H "content-type: application/json" \
  -d '{"oauth_app_id": "clid_01ABcDeFgHiJkLmNoPqRsTuV"}'
```

Here `uprof_01HV9Z` is the user profile and `clid_01ABcDeFgHiJkLmNoPqRsTuV` is the app's client ID, sent as `oauth_app_id`. The bearer token read from `ANTHROPIC_AUTH_TOKEN` belongs to your operator service account. This is the unlink endpoint of Linked billing, which is in beta as part of Claude Platform OAuth.